`environment_id` is the field of `client.beta.sessions.create` that tells a Claude Managed Agents session which environment to use. Its value is the `id` of the object returned by `client.beta.environments.create`, a string of the form `env_...`. In the TypeScript SDK, with `agent` and `environment` already created:

```typescript
console.log(environment.id); // env_...

const session = await client.beta.sessions.create({
  agent: { type: "agent", id: agent.id, version: agent.version },
  environment_id: environment.id,
  async_tools: { type: "enabled" },
});
```